Developers who prefer their editor to a terminal window can run Claude Code without alt-tabbing away from their code. The model and features stay the same, because it is the same agent embedded in the editor. Anthropic offers this as an extension for VS Code and a plugin for JetBrains, and searching the editor's extension marketplace for "Claude Code" finds the one to install.